**Telling whether a preserved-thinking fix worked**

Tallying failed checks request by request gives an inflated picture on preserved-thinking models like Sonnet 5.5 or Claude Haiku 5.5, which tie each `thinking` block to its conversation. A single edit to an early turn leaves stale blocks, and the Claude API finds the same mismatch whenever they are resent, so one break is counted many times over. The useful unit is a conversation that keeps its reasoning. To judge a fix, record for each conversation whether it broke and the turn where that happened, which is the per-conversation count.